Dana leads a small backend team and wants Claude Code to work with an outside service that the team relies on. A colleague sent her the name of a server that speaks the Model Context Protocol (MCP), and she is unsure where in the command line such servers get set up.

The entry point in Claude Code is `claude mcp`, the command for configuring Model Context Protocol servers. Related tasks sit under it as subcommands. For example, `claude mcp login <name>` runs the OAuth flow of a server that is already configured, and `claude mcp logout <name>` clears the OAuth credentials stored for one. Whenever Dana needs to configure an MCP server for Claude Code from her terminal, the command she types begins with `claude mcp`.